Kenji administers a reverse proxy and has been asked to write routing rules for MCP (Model Context Protocol) traffic. The developers say their tools expose a region and a tenant in headers. His first rules match headers called `Region` and `TenantId`, and they never fire.

The names lack a prefix. In SEP-2243 (created 2026-02-04, status Final), which standardizes headers for the Streamable HTTP transport, the `x-mcp-header` property on a tool parameter supplies only the name portion. The client builds the full header name as `Mcp-Param-{name}`:

| Annotation in the tool's `inputSchema` | Header on the request |
| - | - |
| `"x-mcp-header": "Region"` | `Mcp-Param-Region` |
| `"x-mcp-header": "TenantId"` | `Mcp-Param-TenantId` |

The suffix comes from the annotation's value: a parameter called `tenant_id` annotated with `TenantId` yields `Mcp-Param-TenantId`. Kenji rewrites his rules against these names. The proposal is a historical record of the accepted design, and the current MCP specification is authoritative.